**How many entries does a runbook need for agent runs?**

A crossword-publishing company is writing an operations runbook for its clue-writing agent. The draft has separate headings for access to runs, their messages, their attachments and their side conversations, and the author cannot find permission names for the last three.

Claude Models on Google Cloud (Anthropic managed) calls a run a session and gives sessions six IAM permissions:

- `sessions.create`: `POST /v1/sessions`
- `sessions.list`: `GET /v1/sessions`
- `sessions.delete`: `DELETE /v1/sessions/{session_id}`
- `sessions.get`: reading a session, its events, resources and threads
- `sessions.update`: updating a session, sending events, and adding, changing or removing resources
- `sessions.archive`: archiving a session or a thread

Events, resources and threads fall under the last three, so the extra headings can go. `roles/claude.viewer` holds `sessions.get` and `sessions.list`, while `roles/claude.user` and `roles/claude.admin` hold all six.